**The word "global" sounds like my request gets sent to every region at once. What does that endpoint really do for Claude on Google Cloud?**

It routes a request to any region that has available capacity. On Claude Models on Google Cloud (Google managed), global is the recommended one of the three endpoint types, and it fits when you want maximum availability and are flexible about data residency, meaning the geography your requests are kept within.

Select it with the region value `"global"`; its host is `aiplatform.googleapis.com`. In the Anthropic Python SDK:

```python
from anthropic import AnthropicVertex

client = AnthropicVertex(project_id="MY_PROJECT_ID", region="global")
```

When requests have to stay within a geography, the multi-region (`"us"`, `"eu"`) and regional endpoint types exist for that purpose.